`$entry->customID` is the property on a Message Batch result entry in the Claude API PHP SDK that ties the result to its request. It matters because results from `resultsStream()` arrive in any order, so an entry's position says nothing about which request it answers. Indexing results by this property gives a reliable lookup.

```php
$byId = [];
foreach ($client->messages->batches->resultsStream($batch->id) as $entry) {
    $byId[$entry->customID] = $entry->result;
}
```